**Upload File (Claude API, beta Files API)**

Upload File is the operation in the Claude API's beta Files API that uploads a file. It is called with the HTTP method `POST` on the path `/v1/files`, which carries no file ID. Among the five operations of the beta Files API, it is the only one that uses `POST`; the others use `GET` or `DELETE`.

```http
POST /v1/files
```